**`ant --api-key "$KEY" models list` after CLI version 2.0.0**

`ant --api-key "$KEY" models list` fails in version 2.0.0 of `ant`, the command-line tool for the Claude API. The command halts with `flag provided but not defined`, and so does any command that passes `--auth-token`. Both flags had printed a deprecation warning since v1.27.0. They were dropped because a value typed on the command line shows up in shell history and in process listings. Export the key instead:

```bash
export ANTHROPIC_API_KEY="$KEY"
ant models list
```